Some Claude API keys are not tied to a single workspace, and requests made with such a key have to state which workspace they target. Ruby SDK code does this per request: every `create` call made with the unscoped key carries the workspace ID, a string beginning with `wrkspc_`. The keyword argument that holds it is `workspace_id`.

```ruby
client.messages.create(
  workspace_id: "wrkspc_...",
  model: :"claude-opus-5-6",
  max_tokens: 16000,
  messages: [{ role: "user", content: "Solve: 27 * 453" }]
)
```